**Filtering web search results by domain**

Search results from the Claude API web search tool, version `web_search_20250305` in the beta Messages endpoint, can be narrowed by domain in two opposite ways. To keep certain domains from ever showing up, list them in `blocked_domains`. To receive results from a chosen set of domains and nothing else, list that set in `allowed_domains`. Pick one approach per definition, because neither parameter can be used alongside the other.

```json
{"type": "web_search_20250305", "name": "web_search", "blocked_domains": ["example.org"]}
```